**Where does the MCP Inspector keep settings that aren't tied to one server?**

*I've found the per-server settings, but is there a global config somewhere? And what file does it write to?*

Yes. In the MCP Inspector web client, open **Client settings** in the header. It holds install-level configuration, meaning one set of values shared by every server in your list rather than repeated per server. The Inspector saves these values to `client.json`, with two exceptions. The client secret for the enterprise identity provider (IdP) goes to the Inspector's secret store instead, and the webhook receiver address for Events isn't saved at all and lasts only for the life of the process. A footer in the dialog names the secret store in use.